Some servers discard the browser session at login and start a new one. If yours does, supporting sign-up with Claude from a connector (a Beta Service) takes an extra step. Earlier in the flow, your authorization server put the authorization request that Claude sent into the old session, and it still has to complete that request after the person is signed in. So when the reset happens, move Claude's saved request into the new session.